The Claude SMB Tour is Anthropic's series of workshops for small business owners. Alongside the fall release of Claude for Small Business, Anthropic announced that the tour was returning with its partner Tenex. The fall leg consisted of free half-day workshops in 10 US cities: Boston, Pittsburgh, Detroit, Minneapolis, Phoenix, Memphis, Savannah, Bentonville, Tampa, and Raleigh.